`github.com/anthropics/anthropic-cli/v2/cmd/ant` is the Go package path for installing `ant`, the Claude Platform CLI, from source. With Go 1.26.11 or later, pass it to `go install` with the `@latest` suffix:

```bash
go install github.com/anthropics/anthropic-cli/v2/cmd/ant@latest
```

The resulting binary goes into `$(go env GOPATH)/bin`. When that directory isn't already on your `PATH`, append it:

```bash
export PATH="$PATH:$(go env GOPATH)/bin"
```